A freelance translator wants a list of who still owes her money, with names and emails, and without the bills she already cancelled.

For Airwallex, the connector notes in Anthropic's small-business plugin say `list_billing_invoices` needs two filters together:

```
status: FINALIZED
payment_status: UNPAID
```

Both are needed because a `VOIDED` invoice still reports `UNPAID`. The rows carry `billing_customer_id` instead of a customer name, so `retrieve_billing_customer` supplies the name and email. The `number` field is Airwallex's own numbering; her ledger's invoice number, when present, sits in `metadata`. If she narrows the list by date, `from_created_at` and `to_created_at` take the `+0000` offset form, since a trailing `Z` is rejected on the invoice list, a point the notes credit to Airwallex's own trap list. The notes also say to take tool names from the connected server's tool list.